**Compliance API** is an Admin Console setting on the Claude for Government **Config** page that controls whether the Compliance API is available. It is on by default. When it is off, requests are refused, while existing keys stay listed so that they can be revoked. Only tenant administrators can change this setting; for organization owners it is read-only.